**Design note: a latency baseline for a Claude API agent**

*Purpose.* Every later optimization needs a reference point, so the Claude Cookbook's latency eval first times an agent that has no latency lever applied.

*Configuration.* The baseline is Claude Opus 5.5 at medium effort, which is that model's default effort level.

*Loop.* Using the `anthropic` Python package, each iteration makes one timed call:

```python
start = time.perf_counter()
m = client.messages.create(
    **cfg.kwargs(), max_tokens=MAX_TOKENS, system=prompt, tools=tools, messages=history
)
marks = {"done": time.perf_counter() - start}
history.append({"role": "assistant", "content": m.content})
uses = [b for b in m.content if b.type == "tool_use"]
```

`cfg` is the notebook's object for model, effort and thinking settings. The reply's full content, thinking blocks and all, becomes the assistant turn. The requested tools in `uses` are then run, their results are sent back, and the cycle continues until the model records an answer.

*Isolation.* The tools are simulated, and an identical fixed network time applies to every call, so the timings reflect the model. All 154 tasks run three times to limit nondeterministic variance.

*Derived metrics.* Two waits are computed for each task:

- **Seconds per task** is the sum of time to last token (TTLT, the wait for a full response) across the task's calls.
- **Seconds to the first visible token** starts from the moment the first call returned its first token, with a thinking token counting as one. The time that call spent thinking is added, estimated by dividing its thinking tokens by its output speed.

*Known limitation.* Production backend services and networks add latency that this setup does not capture.